AdvisorWorld Reference Data, a plugin in the Claude marketplace, can estimate U.S. state income tax, with one condition attached: it does so when the required inputs are substantiated. Its listing names two further abilities. The plugin can compare jurisdictions, and it can inspect the versions and the coverage of its datasets. Its tools provide reference information and do not give tax or legal advice.